**How background sessions reach a new Claude Code version**

When Claude Code auto-updates, idle background sessions are carried onto the new version in the background. The component responsible is the supervisor, the service that hosts each background session as its own process, and it restarts itself onto the updated version as well. These sessions are the ones shown in agent view, the research-preview screen you open with `claude agents`.